**Before I sit down with Anthropic's "Complete Guide to Building Skills for Claude," what ground does it cover? I'm hoping it goes past the basics into testing and sharing.**

It does reach testing and distribution. The guide runs from planning and structure through to getting a skill out to others, a skill being a folder of instructions that teaches Claude a task or workflow. It lists four things readers will learn: technical requirements and best practices for skill structure; patterns for standalone skills and for MCP-enhanced workflows; patterns Anthropic has seen work well across different use cases; and how to test, iterate on and distribute skills. The material is meant to apply whether you're building for yourself, your team or the community.